The map in Claude Security's `claude-security --tui` view draws the code as dots. Every file is a tile, with longer files getting larger tiles, and in a very large repository a tile stands for a folder. Faint dots are code that no agent has read, orange dots are lines being read now, strong dots are lines already read, and blue dots are files being searched now. The mark `✻` is an agent and `◆` is a lead, a place that a researcher agent reported. A ring, or a label with an ID, is a candidate.